**A normal-looking reply followed by a failed turn**

An agent got its answer, sent the next messages, and received a 404. On Claude API message threads (beta header `message-threads-2026-08-12`), the earlier reply is often worth inspecting. The API may have delivered it without storing it, as happens when `max_tokens` cuts off a closing tool call. A fallback model may have written it, it may hold a `compaction` block, or it may be unfinished. The thread could also have expired. All of these surface as `thread_not_found`.